How does the developer of a board-game rules explainer know that a scoring round really completed? She has 40 test questions, each repeated 3 times, and `/claude-api hillclimb` is iterating on her Claude-powered app against that eval. A completion notification has just appeared for the background runner.

The notification shouldn't be believed until the disk agrees. Each round writes to its own directory, written generically as `vN`. A complete round leaves N×R rows in `vN/results.jsonl`, the number of cases times the number of reps, and a `vN/summary.json` file must exist. For her eval that means 120 rows.

Only after both checks pass is `report.html` regenerated and the score reported. If the rows come up short, the same runner command is launched again and resumes where it stopped.